Notion Memory is a plugin listed in the Claude marketplace on claude.com. Its listing describes it as "Long-term memory for Claude across sessions via Notion", which means that Notion is the tool through which Claude's memory carries from one session to the next. The plugin includes a skill of its own named notion-memory, along with four other Notion skills.